# Troubleshooting entry: installation or setup of Claude Desktop on 3P fails

**Applies to:** Claude Desktop on third-party (3P), which is the standard Claude Desktop application plus a managed configuration that activates third-party inference mode. It runs on macOS, Windows, and Linux (beta).

**Two ways forward.** An administrator facing a failed installation or setup can either match what users see against the known symptoms or produce a diagnostic report for the organization's Anthropic representative.

**Symptoms that have a troubleshooting guide**

1. The app shows the claude.ai sign-in screen.
2. The app shows a configuration error.
3. The workspace or the Claude CLI fails to download.
4. Windows security policy blocks the workspace.
5. Claude keeps crashing after a new version is installed.
6. Endpoint security software blocks chats, tasks, and Code sessions.

The third and fourth entries both involve the workspace, but they describe different problems. One is a download that does not complete. The other is specific to Windows, where a security policy on the device stands in the way of the workspace.

**Producing the report**

1. Open Claude Desktop on the configured device.
2. Go to **Help → Troubleshooting → Generate Diagnostic Report**.
3. Click **Export to file**, which saves a `.zip` file.

Three files in the `.zip` describe the state of the deployment. `managed-config.txt` shows where the configuration was read from and each key's configured or default value, with secrets redacted and anything unparseable listed under `Parse errors`. `provider-status.txt` shows whether the provider settings are complete and valid. `deployment-mode.txt` shows whether the app is running in third-party mode.